**Worked Example: An Illustrator Describes Three Layers of Practice**

Mara, an illustrator, is taking "AI Fluency for Creative Work" on Claude Academy and has reached the Practice Articulation Workbook. The exercise uses the inner loop of Description and Discernment: she states what she does, how she does it, and how she works, and then builds explicit evaluation standards out of those statements. Because Product, Process, and Performance each have a separate loop, she goes around three times.

*Product, what she makes.* She writes, "My editorial illustrations carry one idea." Her standard becomes, "A viewer can state the idea in one sentence without reading the article."

*Process, how she makes it.* She lists her steps, including thumbnail sketches. For that step she writes, "The thumbnails differ in concept, not only in layout."

*Performance, how she works.* The lesson uses this word for her behavior as a working creator. She writes, "I sketch my own ideas before looking at anyone else's." She gives this layer care because the course identifies it as the one most affected by AI over time.

Next she rereads each standard with the workbook's test in mind: could a peer apply it to work that is not hers? An early draft said, "It feels like me." A peer holding a stranger's illustration could do nothing with that line, so she replaced it with the one-sentence standard above.

Mara finishes with a described practice and explicit standards. The next lesson has her point that toolkit at one real piece of work and decide whether AI belongs in it, where, and what responsibilities follow.